# Choosing an API format for a Claude Code gateway

An LLM gateway is a service that sits between Claude Code and the provider that serves Claude. To work with Claude Code, it has to offer clients one or more of three API formats. The environment variables set on the client decide which format Claude Code speaks.

**Choose Anthropic Messages** if clients will set `ANTHROPIC_BASE_URL`. Serve `/v1/messages`, and optionally `/v1/messages/count_tokens`. Pass the `anthropic-beta` and `anthropic-version` request headers through untouched. When a claude.ai login is what authenticates the request to Anthropic, `Authorization` must pass through as well.

**Choose Amazon Bedrock InvokeModel** if clients will set `ANTHROPIC_BEDROCK_BASE_URL` along with `CLAUDE_CODE_USE_BEDROCK=1`. Serve `/model/{model}/invoke` and `/model/{model}/invoke-with-response-stream`, with `/model/{model}/count-tokens` as an optional extra. In this format the values to preserve travel in the request body, as the fields `anthropic_beta` and `anthropic_version`.

**Choose Google Cloud's Agent Platform rawPredict** if clients will set `ANTHROPIC_VERTEX_BASE_URL` along with `CLAUDE_CODE_USE_VERTEX=1`. The platform was formerly called Vertex AI, which explains the `VERTEX` in its variable names. Serve `:rawPredict` and `:streamRawPredict`, and optionally `count-tokens:rawPredict`. Preserve the `anthropic-beta` and `anthropic-version` headers and also the `anthropic_version` body field.

**Fronting Microsoft Foundry or Claude Platform on AWS?** Neither one adds a fourth format. Both implement Anthropic Messages, so that is the format your gateway implements. Claude Code reaches them through dedicated variables, `ANTHROPIC_FOUNDRY_BASE_URL` and `ANTHROPIC_AWS_BASE_URL`. Claude Platform on AWS brings one more obligation: it demands the `anthropic-workspace-id` header on every request, so a gateway in front of it has to forward that header too.